`<skill-path>` and `<file-path>` are the two parts of the URI form `skill://<skill-path>/<file-path>` in SEP-2640, the MCP Skills Extension (created 2026-04-23). `<skill-path>` locates the skill directory within the server's skill namespace using one or more `/`-separated segments. It MAY be one segment, such as `git-workflow`, or nested to arbitrary depth, such as `acme/billing/refunds`. `<file-path>` is the file's path relative to the root of the skill directory, also separated by `/`.

```
skill://pdf-processing/scripts/extract.py
skill://acme/billing/refunds/examples/email.md
```